`roles/claude.user` or `roles/claude.admin` on the project is what a caller of Claude Models on Google Cloud (Anthropic managed) should hold, so verify the role when the first API call returns a permission error. Also verify that `claude.googleapis.com` is enabled on the project being called. This command grants the user role to a service account:

```bash
gcloud projects add-iam-policy-binding my-project-id \
  --member="serviceAccount:my-app@my-project-id.iam.gserviceaccount.com" \
  --role="roles/claude.user"
```

A new grant, or a service that was just enabled, can take a moment to apply.